Customer-managed encryption keys, abbreviated CMEK, are a Claude Platform feature that Anthropic's Claude changelog announced as generally available. The feature lets eligible Claude Platform organizations encrypt certain stored data with a key that the organization itself controls. Two limits are part of the announcement: it applies to eligible organizations, and it covers certain stored data, with no claim that it covers all of it.